An engineer who inherits an application pinned to `claude-sonnet-4-6` may wonder whether the model has a successor and where the differences are written down. That ID belongs to Claude Sonnet 4.6, a legacy model that can still be called on Claude Platform. Anthropic's advice is to consider switching to the current Sonnet, and the changes involved are described in the part of the migration guide devoted to Sonnet 4.6 users. Both the guide and the recommended destination carry the name Claude Sonnet 5.6.